**The one MCP extension pull request that needs a Core Maintainer**

Only one kind of change to a Model Context Protocol (MCP) extension repository waits on a Core Maintainer's approval. It is the pull request, opened by an Extension Maintainer, that relocates a specification to a different stage directory or into `specification/archived/` and links any SEP required for the move. Old links stop working afterward because GitHub has no redirect for moved paths, and repairing them falls to the Extension Maintainers. SEP-3392, the Extension Lifecycle proposal created 2026-09-25, calls this move a stage change.